Whatever type of legal inquiry arrives, certain features mean it should be escalated instead of answered from a template. Some concern who is involved: a regulator, government agency or law enforcement is asking, executive leadership or board members are part of the matter, or media attention is present or likely. Others concern exposure: potential litigation or regulatory investigation, potential criminal liability, or a reply that could create a binding legal commitment or waiver. The last two are a situation the team has never handled and multiple jurisdictions with conflicting requirements. Anthropic's legal plugin calls these the universal escalation triggers of its legal-response skill.